A debate practice app has a helper function that picks whichever piece of the conversation came last and flags it for reuse. Sometimes that piece is Claude's reasoning, sometimes a reference to a briefing paper, and sometimes a blank placeholder that the interface inserts between rounds. In Claude prompt caching, where `cache_control` marks the end of a reusable prompt prefix, all three are exceptions to the rule that most blocks can be cached.

A thinking block, which holds Claude's reasoning, cannot be cached directly with `cache_control`, although it can be cached alongside other content when it sits in a previous assistant turn. A sub-content block, such as a citation, cannot be cached directly either, so the mark belongs on the top-level block instead. An empty text block cannot be cached at all. The helper should skip these three kinds and mark an ordinary top-level block.